Vault credentials in a restored self-hosted Claude Managed Agents database are the ones that existed when the backup was taken. The restored database holds those secrets, and the server can use them as soon as it starts. For any vault credential that you replaced or removed after the backup, revoke the earlier version at the service that issued it.